A freelancer maintains a genealogy research assistant on Claude Fable 5.2. To reproduce a customer's bug, she exports the conversation, removes the reasoning entries that look blank, and replays it through her own unrelated account.

Both steps change what the model receives. Claude Fable 5.2's `thinking` blocks should go back unchanged on every turn, and that includes the empty ones, so the export must keep them all as they are. The account matters too: the API drops Claude Fable 5.2 thinking blocks that another account produced. Her replay would therefore run without the original reasoning. A stored conversation has to be replayed through the account that produced it, or through an account linked to that one, which here means the client's account or one linked to it.